**My change to the Anthropic Python SDK made some snapshot assertions go stale. How do I update them, and what's this `-n0` flag about?**

Some tests in anthropics/anthropic-sdk-python use the `inline-snapshot` library. After making changes, update those snapshots by rerunning the tests with two options:

```bash
./scripts/test --inline-snapshot=fix -n0
```

The `--inline-snapshot=fix` option updates the snapshots. The `-n0` option disables parallel execution, and it is required whenever you use the `--inline-snapshot` option, because `inline-snapshot` is incompatible with pytest-xdist.